Claude Opus 4.8 can be moved off its default design style (cream background, serif display fonts, terracotta/amber accent) by two prompting techniques that work reliably. The first is to specify a concrete alternative, and it succeeds because the model follows explicit specs precisely. The second is to have the model propose options before it builds anything. Asking for proposals breaks the default and has a further benefit, since users get control over the direction that is built.